If Claude makes fewer parallel tool calls in a Messages API loop, the shape of the conversation history is worth checking. Three user messages with one result each look like three single-tool requests, whereas one user message with three results preserves parallel calling. The advice comes from a Claude Academy lesson whose demo ran on Claude Sonnet 5 (`claude-sonnet-5`) in September 2026; newer models may behave differently. The common cause is splitting `tool_result` blocks, the blocks that carry tool output, across several user messages.